**What to line up before installing behind a corporate proxy**

An engineer at a furniture retailer is scheduling the first install of an MCP tunnel for Claude Enterprise so that Claude can use an inventory MCP server. Outbound web traffic goes through a company gateway, and she planned to deal with it after the install.

The order should be reversed. For a new install, the forward proxy setup comes before the Helm setup or the Docker Compose setup starts.

Any install behind an HTTP forward proxy, new or already running, needs these:

* The address of a forward proxy that allows the tunnel stack's connections to Anthropic.
* A path for other outbound connections, such as image pulls.
* An entry for the forward proxy's egress address on the organization's IP allowlist, if the organization has one.

If the retailer has no IP allowlist, the third item doesn't apply.